# Review notes: a draft sales sheet on EFS cloud support

A teammate drafted a sheet telling our account managers where we can offer Enterprise Frontier Safeguards (EFS) to customers. EFS lets eligible customers of our Claude-based product use supported models with their safety data in a bucket that we or they hold. The draft read:

> Google Cloud: Fable, Opus, Sonnet, Haiku.
> AWS: all models.

**Comment 1: the Google Cloud line merges two offerings.** The four families are correct for Claude Models on Google Cloud (Anthropic managed) only. Claude Models on Google Cloud (Google managed) stops at Claude Fable 5.2, 5.1 and 5. Split the line in two.

**Comment 2: name versions for the Anthropic managed row.** A family name suggests every version. Write out what it shares with the Claude API: Claude Fable 5.2, 5.1 and 5; Claude Opus 5.6, 5.5, 5, 4.8, 4.7, 4.6 and 4.5; Claude Sonnet 5.6, 5.5, 5 and 4.6; Claude Haiku 5.5 and 4.5.

**Comment 3: the Google managed row needs a setup note.** Starting EFS on that platform means following its own setup steps, so point account managers to them.

**Comment 4: "all models" belongs to one AWS offering.** Claude Platform on AWS is the one that lists all models. Amazon Bedrock (bedrock-runtime) lists Claude Fable 5.2, 5.1 and 5, with nothing from the Opus, Sonnet or Haiku families. As drafted, the sheet could lead someone to promise Claude Haiku 5.5 with EFS on Bedrock.

**Comment 5: state the API and status.** Each of these four rows is a beta on the Messages API, and the sheet says neither.